An auction house produces catalog entries for antique clocks, and its developer has spent an afternoon hunting for the new name of a setting he used to keep the wording restrained. He assumes that when the Claude API drops a knob, a successor knob takes its place.

For `temperature`, `top_p` and `top_k`, Anthropic recommends no successor parameter. The replacement has two parts: omit the three parameters from the request, and shape Claude's behavior through prompting. Keeping them causes a 400 error on API version `2026-10-21`, which removed them. Earlier API versions return that error for non-default values on Claude 4.7 and later models and Claude Mythos Preview. So the developer deletes his `top_k` setting and states the house style in the prompt:

```text
Describe the clock in three factual sentences: maker, period, condition.
Use no superlatives.
```